**`not_checked` in an Inference hooks file frame**

`not_checked` is a value of `sensitivity_labels.type` in the file frame that Anthropic sends to an AI security server before an uploaded file is stored or reaches Claude. It applies to Inference hooks, a Claude Enterprise feature whose file checks are in beta. The value means Anthropic didn't read the Microsoft Purview labels, or the read didn't finish. Its `reason` is one of these:

- `time_limit`: the read ran out of time. Anthropic waits 1 second for labels.
- `failed`: the read failed, was skipped, or couldn't be relied on.
- `not_supported`: the upload route doesn't read labels.
- `null`: no other reason fits.